`phoneDownloadVoicemailFile` is the Zoom Phone API operation that downloads a phone voicemail. It is a GET request whose single path parameter is `{fileId}`, a file ID. That sets it apart from the calls that get details for, update or delete a voicemail, which take `{voicemailId}`. The Zoom plugin's rest-api skill in anthropics/knowledge-work-plugins lists it under the Voicemails tag, relative to the base URL `https://api.zoom.us/v2`.

```
GET /phone/voice_mails/download/{fileId}
```